**Sorry if this is basic. I deployed the sample hello server behind an MCP tunnel using Helm. Is the address for Claude `http://hello-mcp:9000`?**

That is the upstream address the tunnel routes to inside your cluster. Claude Platform uses the tunnel URL, which has this form:

```
https://<route>.<your-tunnel-domain>/<path>
```

Here `<route>` is a key under `gateway.config.routes` in your Helm values, and `<path>` is wherever the upstream MCP server serves. The sample's route is `echo: http://hello-mcp:9000`, so its URL is `https://echo.<your-tunnel-domain>/mcp`.

Put that URL in a Managed Agent session or a Messages API request, and you verify the deployment end to end from Anthropic's side. MCP tunnels on Claude Platform are in research preview.